tres-report-analyzer, a skill in the TRES Finance plugin for Claude Code, classes Transaction Ledger, Realized Gains & Losses and Cost Breakdown as transaction reports. On these exports it looks at the total transaction count and date range, the largest transactions by fiat value, and total realized gains or losses where applicable. It also produces a classification breakdown, meaning how many transactions there are of each type, and checks for any that are unclassified.